# Onboarding note: our C# ticket router and its JSON schema

Welcome to the support tooling team. The router asks Claude Opus 5.6 to sort each ticket, and it relies on structured outputs, the Claude API feature that holds a response to a JSON schema included in the request.

In the Claude C# SDK, the schema is a `Dictionary<string, JsonElement>`. It is assigned to the `Schema` property of a `JsonOutputFormat`, which becomes the `Format` of the `OutputConfig` on `MessageCreateParams`. Each dictionary value is produced by `JsonSerializer.SerializeToElement(...)`, including the lone `false` for `additionalProperties`.

```csharp
var client = new AnthropicClient();

var response = await client.Messages.Create(new MessageCreateParams
{
    Model = Model.ClaudeOpus5_6,
    MaxTokens = 1024,
    Messages = [new UserMessageParam { Content = "Route this ticket: I was billed twice." }],
    OutputConfig = new OutputConfig
    {
        Format = new JsonOutputFormat
        {
            Schema = new Dictionary<string, JsonElement>
            {
                ["type"] = JsonSerializer.SerializeToElement("object"),
                ["properties"] = JsonSerializer.SerializeToElement(new
                {
                    queue = new { type = "string" },
                    urgent = new { type = "boolean" },
                }),
                ["required"] = JsonSerializer.SerializeToElement(new[] { "queue", "urgent" }),
                ["additionalProperties"] = JsonSerializer.SerializeToElement(false),
            },
        },
    },
});

if (response.Content.Select(block => block.Value).OfType<TextBlock>().FirstOrDefault() is { } textBlock)
{
    var routing = JsonSerializer.Deserialize<JsonElement>(textBlock.Text);
    Console.WriteLine(routing);
}
```

Look at the last few lines. The JSON arrives as text, so the router unwraps every content block through `block.Value`, keeps those of type `TextBlock`, and takes the first one. `JsonSerializer.Deserialize<JsonElement>` then parses its `Text`. The `is { } textBlock` pattern skips the parsing when no text block is found.

You may also work on our replay script, which uses the Claude TypeScript SDK and the same two fields. It hands a plain JSON schema to `client.messages.parse()` by setting `output_config.format` to the result of `jsonSchemaOutputFormat()`, imported from `@anthropic-ai/sdk/helpers/json-schema`. That helper needs no Zod installation, and the API returns a schema-conforming response there too.